"Upload failed: 409" is all that a podcast network's publishing tool writes to its log. Nobody can tell whether to rename the plugin or wait, and there is nothing useful to send to support.

The Plugins API for Claude Enterprise organizations returns more than a status. Errors use the standard Claude API error shape, and the body's `request_id` is the value to quote when contacting support. When one status has several causes that call for different handling, the error carries `error.details.error_code`. It adds `error.details.plugin_id` or `error.details.plugin_version_id` when the cause involves one:

```json
{
  "type": "error",
  "error": {
    "type": "invalid_request_error",
    "message": "...",
    "details": {
      "error_code": "plugin_name_taken",
      "plugin_id": "plugin_01Hq3vX8kZcN2mB7pR4tY9wL"
    }
  },
  "request_id": "req_018EeWyXxfu5pfWkrYcMdjWG"
}
```

The tool should log these fields and branch on `error_code` when it is present. In this response, `plugin_id` identifies the plugin that already holds the name.